**Finding out whether a server honors the rules**

Marcus manages developer tools for a news publisher. He has been asking engineers to try forbidden commands on each remote server to see whether the company's limits hold there.

Claude Desktop 3.6556.1 or later has a policy check for SSH remote sessions, in which Claude Code runs on the host. Claude Desktop asks Claude Code there which permission rules apply. The check fails in either of two cases:

- Claude Code lists none of the deny and ask rules sent with the organization's policy as managed policy.
- Claude Code reports that it left out the policy, and a limit from that policy is missing from the managed settings that it applies instead.

Marcus needs his devices on 3.6556.1 or later to get the check. The result is Claude Code's own report rather than proof, and a failed check blocks nothing.